An employment litigator has a mailbox export that mixes routine HR messages with emails from lawyers, and nobody has sorted it yet. He still needs a working timeline. At the privilege gate of the `/chronology` skill in Anthropic's claude-for-legal repository, posture B, "Mixed or not yet screened," fits his case. Claude extracts and gives every entry a `priv` flag with one of three values:

- `ok`: drawn from clearly non-privileged material
- `flag`: drawn from potentially privileged material, meaning attorney-client, work product or common interest
- `review`: the source is unclear

Flagged entries are visually marked in the output so that he can spot them. If he produces the Statement-of-Facts variant of the chronology, those flagged entries are filtered out by default.